`auto_stop` is an option on the work poller for Claude Managed Agents self-hosted sandboxes; when on, it posts a stop signal after the poller's iterator exits. Set `auto_stop=False` in Python whenever the poller's claimed items go to `handle_item()`. That method force-stops the work item itself, so the poller has no stop call to make.

```python
client.beta.environments.work.poller(
    environment_id=environment_id,
    environment_key=environment_key,
    block_ms=None,
    reclaim_older_than_ms=2000,
    drain=True,
    auto_stop=False,
)
```